A permission error from `client.beta.agents.create` is a matter for the organization's admin, since Managed Agents (beta) is otherwise enabled by default for API organizations. On the local side, two versions matter: Python must be 3.11 or later, and the public `anthropic` Python SDK must be 2.0 or later. The SDK takes care of sending the beta headers. Memory stores, agents, sessions and dynamic workflows all come from Managed Agents. These are the access requirements of the knowledge-wiki quickstart in the anthropics/claude-quickstarts repository.